**QuickDesign skill: "music: off" and "subtitles: off" in the plan summary**

The QuickDesign skill in anthropics/claude-plugins-community tells Claude to surface two flags in its plan summary for a Seedance reference-to-video (R2V) job:

```
music: off
subtitles: off
```

They correspond to the skill's default prompt lines, "No music score. No subtitles or on-screen text.", which suppress an automatic music bed and burned-in captions. The flags are presented as settings that the user can flip.